Testing an MCP gateway in self-hosted Claude Managed Agents calls for a trimmed copy of the server's settings with a local key path. Keep `mcp` and `agent_identity`, bring `limits.mcp_call_timeout` along when the server has it, and leave out the rest. Set `key_file` to where the key sits on the test machine, such as `./agent-identity/signing-key.pem`, or `./compose/agent-identity/signing-key.pem` after a move into `compose`. The copy is what `check-gateway` takes in `-config`:

```bash
./cma-server check-gateway -config check-gateway.yaml -agent agent_011CYm1BLqPXpQRk5khsSXrs \
  -url https://mcp-gateway.example.com/tickets
```